A team building a Claude-powered help bot for a hotel chain has spent eight rounds adding policy details to its prompt. Early additions lifted the eval score, and recent ones do nothing.

Their process is hill-climbing on an eval: analyze the failures, apply a change, run the fixed eval again. The hill-climbing guide in the `claude-api` skill (reached with `/claude-api hillclimb`) explains the slowdown. The loop assumes that every failure is caused by the artifact being tuned, which here is the prompt. After the easy content gaps are filled, that assumption breaks. The leftover failures come more and more from the grader, the harness that runs the cases, the structure of the artifact, or plain variance. More hotel policy text cannot move any of those, so the team should find out what is causing the remaining failures before writing more content.